**Claude's connectors** is the Claude Tag admin tab where the Gong connector is added. Go to Organization settings > Claude Tag > Claude's connectors, click **Add**, select **Gong**, fill in the connect form, and click **Connect** to save. If this is the first Gong credential added from the tab, it is on in every workspace and channel once saved, so settle any narrower reach before clicking Connect.